Around half of Spotify's pull requests were flowing through a single system at the time of Anthropic's Claude Agent SDK case study. That system lets Spotify make one code change in many repositories simultaneously, whether the number is in the dozens, the hundreds or the thousands. Spotify launched it in 2022 under the name Fleet Management, and in July 2025 integrated the Claude Agent SDK into it.